Claude Enterprise organizations can work with analytics, role-based access control (RBAC) and spend limits from code, because current releases of the Anthropic SDKs include endpoints for each. For spend limits, the path is `client.beta.organization.spend_limits`. Groups are under `client.beta.organization.rbac_groups` and roles under `client.beta.organization.rbac_roles`. The Claude Enterprise Analytics API is reached through `client.beta.organization.analytics`.